Monthly API credits on Max, Ultra, and Team plans exist for one purpose: building your own apps and agents on the Claude Platform. Because of that purpose, two kinds of usage fall outside them. Interactive Claude Code sessions, whether in the terminal, an IDE, the desktop, or the web, aren't covered. Extra usage after you reach your plan's limits isn't covered either.